Restarting the container did nothing for a library consortium's settings-snapshot service, and neither did waiting a day. Each call to `GET /v1/compliance/organizations/{organization_id}/settings` on Claude's Compliance API fails the same way:

```text
Missing required scopes. Got: ['read:compliance_org_settings'] Needed one of: ['read:compliance_org_data', 'read:org_audit']
```

`Got:` shows what the key carries, and here that is only a retired scope that authorizes nothing. This 403 `permission_error` will return on every call. Editing the key is not possible, because Compliance Access Key scopes are immutable after creation.

The repair has three steps, in order:

1. Create a new Compliance Access Key with `read:compliance_org_data` selected.
2. Update the service to use it.
3. Delete the old key.

Any of the consortium's keys that already carries `read:compliance_org_data` is unaffected by the retirement.